**Q: I already ask Claude Code for subagents, but the results are hit and miss. How should I word the request?**

Being explicit matters, and Anthropic's April 2026 guide to subagents (isolated Claude instances that return only their results) gives four tips for conversational requests:

- Scope tasks clearly. "Explore how payments work" beats "explore everything."
- Request parallelization explicitly when tasks are independent, with wording such as "these can run in parallel."
- Specify what should be returned, whether summaries, specific findings or recommendations.
- Ask for fresh context when unbiased analysis matters, for example "Use a subagent that does not see our previous discussion."